**`GET /v1/organizations/analytics/cost` and its parameters**

`GET /v1/organizations/analytics/cost` is the cost endpoint of Claude Platform's beta Usage and Cost Analytics API, and it reports an organization's cost in USD. The filters, grouping dimensions, and time buckets of `GET /v1/organizations/analytics/usage` all work on it. Sorting has its own set of values: `order_by` takes `amount` (cost after discounts), `list_amount` (cost at list prices), or `time`, and defaults to `amount`.